**Credential sources for the self-hosted Agent Proxy**

The self-hosted Agent Proxy can add a credential to a request from a Claude Code session, and it draws that credential from one of three sources. The first is its own secrets file, a YAML file on the proxy's machine. The second is its own cloud identity, available on AWS or Google Cloud. The third is credentials saved in your organization's settings, in a bundle under Organization settings > Claude Tag, which Anthropic stores.